**What does "Your session has expired" mean in Claude Desktop?**

*I'm on the help desk. One ticket says "Your sign-in has expired" and another says "Your session has expired." Are these two separate problems? Our Claude Desktop is managed through the Enterprise Admin Console.*

Both messages point to the same event: the user's Claude sign-in has expired, which happens about once a month. Claude Desktop 2.42304.0 or later displays either **Your sign-in has expired** or **Your session has expired**, and offers a **Sign in again** button with it.

Tell both users to click **Sign in again**. Until they do, the app won't download configuration changes or report usage analytics, although conversations in a running app continue.